# Questions about everyday use of Claude Code 2.1.314

**I left a very long conversation open in VS Code. What happens when I return?**
Claude Code 2.1.314 (October 30, 2026) added idle compaction to VS Code and to Claude Desktop's Code tab. A conversation of 200K+ tokens that sits idle gets summarized. Your next message uses that summary if the prompt cache has expired by then.

**Does idle compaction apply with telemetry off, or on Vertex?**
The same release changed it to run for subscribers with telemetry turned off. On Bedrock, Vertex, Foundry and LLM gateways, it runs once the one-hour prompt cache is on.

**Can I search my history for something I pasted?**
Yes. Ctrl+R, the prompt history search, was improved in 2.1.314 to look at the text inside collapsed `[Pasted text]` pills.

**How do I turn hyperlinks off?**
Set `FORCE_HYPERLINK` to `false`, `no` or `off`. Version 2.1.314 changed those three values to switch hyperlinks off; previously they switched them on.

**Why did my donut chart request come back as bars?**
The bundled dataviz skill was updated in this release. It meets requests for donuts and pies with one of two forms: ranked bars, or a segmented bar with its values printed.

**Why are the axis numbers not abbreviated?**
That skill's guidance also changed. It advises full tick labels on the y-axis for values under 10,000, and full horizontal labels for values under a million where the labels fit.